**Reference sheet: reported results from three retail deployments of Claude**

"The Enterprise AI Transformation Guide for Retail", published by Anthropic, lists outcomes for three real-world examples: Shopify (a global e-commerce platform), L'Oréal (a global beauty company) and Lotte Homeshopping (a Korean home shopping operator). All figures below are as reported in the guide.

| Company | Measure | Reported result |
|---|---|---|
| Shopify | Time to merchants' first sales | Days rather than weeks |
| Shopify | Analytics insights | Accessible without technical expertise |
| Shopify | Internal applications | Built in minutes by employees across departments |
| L'Oréal | Accuracy on conversational analytics applications | 99.9%, up from 90% |
| L'Oréal | Monthly use | 44,000 users, 2.5 million messages per month |
| L'Oréal | Daily use | 15,000 unique users across the internal AI platform |
| Lotte Homeshopping | Quality assurance (QA) delays | Reduced by 30-40% |
| Lotte Homeshopping | Product launch timelines | Reduced across categories |
| Lotte Homeshopping | Partner support | 24/7, with increased satisfaction scores |

Shopify's internal result comes from teams building their own tools with Claude, with no wait for engineering support. Lotte Homeshopping's results relate to Moni, its Claude-powered assistant for partner suppliers.

The guide offers these cases in support of two claims. One is that AI-native operations come from reimagining whole workflows around AI capabilities, since implementing point solutions does not move an organization beyond isolated pilots. The other is that breakthrough results in a single function are used by organizations to catalyze adoption across the enterprise.